Watching a big refactor in Claude Code, Omar sees one agent's name change to end in `(retry 1)`. Its detail reads `attempt 2 (stalled)`. He wonders whether he should intervene, and whether the half-done edits were rolled back.

The refactor is a dynamic workflow, a script that coordinates many subagents, and `/workflows` is the view that shows its progress. When an agent's output stops arriving for long enough, Claude Code ends that attempt and starts the agent over from the same prompt. The suffix and detail line mark that restart, which is automatic and needs nothing from Omar.

The edits were not undone. Any files the stalled attempt already changed stay changed when the new attempt begins.